**Q: If I get a repo mount wrong in Claude Managed Agents, will the agent burn tokens before I find out?**

No. In Claude Managed Agents, Anthropic's hosted agent service, each run of an agent is a session, and you start one with `sessions.create()`. That call resolves the session's resources, meaning the files and repositories you asked to have mounted. A bad mount therefore surfaces right at session creation, before any tokens are spent.

In practice, put your handling for mount problems around the `sessions.create()` call. You do not need to send a kickoff event and watch the agent stumble to learn that a mount was wrong, because the problem shows up before the agent has done any work.